The Wyndham Hotels and Resorts listing in the Claude marketplace offers sample prompts to try. Among them are "Find a pet-friendly hotel near Great Smoky Mountains National Park under $175 per night," "Compare family-friendly hotels in Orlando with free breakfast and a pool," and "Show me airport hotels near LAX for an early morning flight." Another asks, "Which Wyndham hotel near a beach in Europe gives me the best value for 100,000 Wyndham Rewards points?" One more reads, "Plan a New England road trip with Wyndham hotels along the route."